To find the address of Zoom's media server, a client first completes the handshake on the signaling connection, since the response to that handshake holds the address in `media_server.server_urls.all`. The address for the signaling connection arrives earlier, as `server_urls` inside the webhook payload. This is how URL discovery works for the signaling (control) and media (data) WebSockets of Zoom RTMS, as described by the partner-built Zoom plugin in the anthropics/knowledge-work-plugins repository.